Kenji, a game developer, blocked Claude Code's sandbox from reading a large folder in his home directory. One subfolder inside it holds shared asset definitions that his build needs, so he has been copying those files into the project before every session.

The copying can stop on Claude Code 2.1.77 or later. That release, dated March 17, 2026, added `allowRead`, a sandbox filesystem setting that re-allows read access within `denyRead` regions. `denyRead` marks the areas where reading is blocked, and `allowRead` opens an exception inside them.

Kenji keeps the large folder under `denyRead` and adds only the asset subfolder to `allowRead`. The rest of the folder stays blocked while the asset definitions become readable where they already are.